Nadia maintains manifests for a fintech team. Her cluster has a ConfigMap describing tokens and a Secret holding one, but the pod sees neither. The self-hosted Agent Proxy for Claude Code needs both mounted read-only, plus a variable pointing at its secrets file. She adds these settings under her container's name and rolls out the pod spec:

```yaml
spec:
  securityContext:
    fsGroup: <proxy-group-id>
  containers:
    - name: agent-proxy
      env:
        - name: SELF_HOSTED_AGENT_PROXY_SECRETS_FILE
          value: /etc/agent-proxy-config/secrets.yaml
      volumeMounts:
        - name: secrets-file
          mountPath: /etc/agent-proxy-config
          readOnly: true
        - name: secret-values
          mountPath: /etc/agent-proxy-secrets
          readOnly: true
  volumes:
    - name: secrets-file
      configMap:
        name: agent-proxy-secrets-file
    - name: secret-values
      projected:
        defaultMode: 0440
        sources:
          - secret:
              name: example-api-token
```

If the pod already sets `fsGroup`, she keeps it. Otherwise she uses a group that only the proxy's user is in. Each further Secret gets another item under `sources`. A secrets file that doesn't parse keeps the proxy from starting, so after the rollout she checks that `/readyz` answers 200.